**Programmatic tool calling isn't covered by Messages API eligibility**

*I've been treating programmatic tool calling as plain tool use with no storage involved. Someone on my team disagrees. Who's right?*

Your teammate. Programmatic tool calling on the Claude API is used through `/v1/messages` with the `code_execution` tool, and it is built on code execution containers. Its data is retained for up to 30 days.

Consequently, it is ineligible for zero data retention (Legacy ZDR and the beta Enterprise Frontier Safeguards ZDR) and for HIPAA readiness, although standard Messages API calls qualify for both. A ZDR arrangement can't be relied on to block it: the data it handles simply falls outside the arrangement. With HIPAA readiness enabled, don't send protected health information (PHI) through it.